`contact_center:write:team:admin`, `contact_center:update:team:admin` and `contact_center:delete:team:admin` are the three granular OAuth scopes that change teams in Zoom Contact Center. As listed in the Zoom plugin's `granular-scopes.md` in Anthropic's knowledge-work-plugins repository, the write scope covers Create a team, Assign team agents and Assign team supervisors. The update scope covers Update a team and Move a team. The delete scope covers Delete a team, Unassign team agents and Unassign team supervisors.